# Reverse lookup: from matcher value to Claude Code hook event

A Claude Code hook is a shell command run on a lifecycle event, and its `matcher` is read against a field specific to that event. The same word can therefore mean different things under different events. `clear` and `resume` describe how a session started under `SessionStart` and why it ended under `SessionEnd`. `compact` is a way of starting under `SessionStart` and a load reason under `InstructionsLoaded`. Similar-looking values need care too: `session_start` belongs to `InstructionsLoaded`, while `session` belongs to `Interrupt`.

| Values | Event | Field filtered |
| :- | :- | :- |
| `startup`, `resume`, `clear`, `compact`, `fork` | `SessionStart` | how the session started |
| `clear`, `resume`, `logout`, `prompt_input_exit`, `other` | `SessionEnd` | why the session ended |
| `init`, `maintenance` | `Setup` | CLI flag that triggered setup |
| `session_start`, `nested_traversal`, `path_glob_match`, `include`, `compact` | `InstructionsLoaded` | load reason |
| `user_settings`, `project_settings`, `local_settings`, `policy_settings`, `skills` | `ConfigChange` | configuration source |
| `slash_command`, `register_repo_root` | `DirectoryAdded` | how the directory was added |
| `user`, `session`, `system` | `Interrupt` | interrupt source |

Values that name an error point to `StopFailure`, which filters on error type. They are `rate_limit`, `authentication_failed`, `oauth_org_not_allowed`, `account_on_hold`, `billing_error`, `invalid_request`, `model_not_found`, `server_error`, `max_output_tokens`, `cloud_credential_error` and `unknown`. A hook meant for rate limits and server errors only would sit under `StopFailure` with the matcher `rate_limit|server_error`.